**Size, pace and progress output of the RAG end-to-end evaluation**

The end-to-end evaluation in the Claude Cookbook guide "Retrieval augmented generation" (July 2, 2024) covers 100 questions and prints a running accuracy along the way:

```
Processed 20/100 questions. Current Accuracy: 0.7000
```

During the recorded run, Claude 3 Haiku generated the answers, Claude 3.5 Sonnet judged them, and each question took roughly 5 to 6 seconds. Re-running on current models should be expected to give different absolute values. A full run can take a while and may hit rate limits depending on usage tier, so skipping it is an option for conserving tokens.